While tidying his session list on claude.ai, a data engineer removed some entries he didn't recognize. Back in Claude Code, the bug report he was waiting for never came, and Claude sent a short status message instead.

His review was an ultrareview (`/code-review ultra`, a research preview), which runs as a cloud session on Anthropic's infrastructure, and the message shows what happened to that session. If the cloud session is stopped or archived on claude.ai before the review finishes, Claude says the review was stopped. If the session was deleted, Claude says the session wasn't found. The "wasn't found" message has a second cause as well: signing in to a different Claude account or organization after launching the review. He should check which account he is signed in to before concluding that he deleted the session.